`Anthropic::Models::TextBlock` is the class of a text content block in the Anthropic Ruby SDK. When the Claude Messages API returns a message, `message.content` holds its blocks and can be iterated with `each`. Checking `block.is_a?(Anthropic::Models::TextBlock)` keeps only the text blocks, and `block.text` gives the string for `puts`.

```ruby
message.content.each do |block|
  puts block.text if block.is_a?(Anthropic::Models::TextBlock)
end
```